Seeing the pages of a generated Word document means turning it into images. The file is converted with `python scripts/office/soffice.py --headless --convert-to pdf output.docx`, and `pdftoppm -jpeg -r 100 output.pdf page` produces JPEGs whose numbers are zero-padded to match the page count, so twelve pages run from `page-01.jpg` to `page-12.jpg`. Before that, `zip -d output.docx '*/'` removes folder entries from the archive; Word has refused a file that had them when opened through a cloud co-editing service. Rendering and then reading the images is the verification step in Anthropic's docx skill.